**What Claude can and cannot do with images**

People who ask whether Claude "makes pictures" are usually asking about one of three separate abilities, and the answer differs for each.

The first ability is producing photos or illustrations. Claude does not do this the way image-generation tools do. A request for a photograph of a mountain lake or an illustrated storybook character asks for the kind of output those tools produce, and Claude does not generate it in that manner.

The second ability is building explanatory visuals. Claude can construct diagrams, charts, and interactive visuals directly inside a conversation. Their purpose is to help the user understand something. A student trying to follow the stages of the water cycle, for example, could ask Claude for a diagram of those stages and see it in the chat itself. This capability is in beta, and it is offered on Claude web and on Claude desktop.

The third ability runs in the opposite direction, from the user to Claude. A user can upload an image, and Claude can view it and analyze it. The same student could upload a water cycle figure from class notes and ask Claude to explain what it shows.

In summary, photo and illustration generation in the style of image-generation tools is not something Claude offers. Diagrams, charts, and interactive visuals are available as a beta feature on web and desktop. Viewing and analyzing uploaded images is also supported.